A university IT team connects its course-catalog server to Claude Enterprise and is writing a runbook for a maintenance window. The live tunnel now goes through the campus proxy, and the remaining job is to shut the old direct path.

For a running MCP tunnel stack on Helm whose forward proxy was added under `mcpServers` in the chart's egress policy, finishing that policy takes three steps, in this order:

1. In `values.yaml`, give `networkPolicy.egress.anthropic` the forward proxy's IP ranges and port.
2. Remove only the forward proxy from `networkPolicy.egress.mcpServers`, where its entry was temporary.
3. Apply the change to the running tunnel stack.

The runbook needs one precondition: the tunnel client's `doctor` check must first show that each pod uses the forward proxy, because a client still connecting directly loses its connection when that route closes.